It is late in an on-call shift, and Noor has only a terminal and her AWS credentials. She wants a quick look at how an agent on Amazon Bedrock is configured, without writing a program.

One curl command to the Get Agent (Amazon Bedrock) endpoint of the Claude API beta retrieves the Managed Agents agent. Noor sets the environment variables `AWS_REGION`, `AGENT_ID`, `AWS_ACCESS_KEY_ID`, `AWS_SECRET_ACCESS_KEY` and `AWS_SESSION_TOKEN`, then runs:

```bash
curl https://bedrock.$AWS_REGION.amazonaws.com/anthropic/v1/agents/$AGENT_ID \
    -H 'anthropic-version: 2026-10-21' \
    -H 'anthropic-beta: managed-agents-2026-04-01' \
    --aws-sigv4 "aws:amz:$AWS_REGION:bedrock" \
    --user "$AWS_ACCESS_KEY_ID:$AWS_SECRET_ACCESS_KEY" \
    -H "x-amz-security-token: $AWS_SESSION_TOKEN"
```

The `--aws-sigv4` option signs the request for the `bedrock` service, and `--user` supplies the access key ID and secret access key. Because this command leaves out the optional `version` query parameter, the response describes the most recent version of the agent.